**My reasoning level seems to have no effect**

*I changed the per-request reasoning hint in my Foundation Models code, yet Claude's effort stays put. What could override it?*

Check the `ClaudeLanguageModel` initializer for `fixedEffort:`. In Claude for Foundation Models (Swift, beta, OS 27), that value pins the effort level for every request and takes precedence over the framework's per-request reasoning hints:

```swift
ClaudeLanguageModel(name: .opus5_5, auth: auth, fixedEffort: .xhigh)
```

With this model object, requests run at `xhigh` whatever hint they carry. Remove `fixedEffort:` if you want the hints to count.

When no effort is sent at all, the Claude API uses the model's own default level. That default differs by model, so changing models can change the effort you get. Any level you set must be one the model accepts.